**Freeing disk space used by Claude Desktop**

A freelance translator's laptop is nearly full, and she suspects months of old Claude tasks. She has been poking through folders, unsure what to delete.

Storage in Claude Desktop's Settings is built for this. Added in v3.1623.0 (2026-10-20), it shows the disk space Claude uses and frees space by removing inactive Cowork tasks and Code sessions. She can open it from Settings, from the low disk space warning, or by typing `/storage` in Cowork or Code.

Third-party deployments did not get it in that release. It reached them in v3.6556.1 (2026-10-22), under Settings > This computer > System. There it deletes inactive chats and Cowork tasks, cleans up inactive Code sessions, and opens from the low-disk-space warning or with `/storage` in Chat, Cowork and Code.